Reading an organization's Claude security comparison through an API, instead of opening a page in Organization settings, is possible under one condition: the organization must have the Compliance API. What that API returns matches the results shown in the security center, the beta Claude Enterprise page covering security settings for chat, Cowork, and Claude Code.